**Worked example: rebuilding a team directory view on the Claude Admin and Analytics APIs**

An internal page lists RBAC (role-based access control) groups, their members and roles, and each person's usage. It is moving to Claude API version `2026-10-21`. The old Python readers were these:

```python
roles = group["roles"]
parent = member["group_id"]
label = role["name"]
person = row["actor"]["email"]
days = activity["summaries"]
```

None of those fields is returned under the new version. The rewritten lines:

```python
role_ids = group["role_ids"]
parent = member["rbac_group_id"]
label = role["display_name"]
person = row["actor"]["email_address"]
days = activity["data"]
```

The first three lines concern the Admin API. Version `2026-10-21` gave RBAC groups `role_ids` in place of `roles`, RBAC group members `rbac_group_id` in place of `group_id`, and RBAC roles `display_name` in place of `name`. The page's "remove member" button needs the second fix too, since the response to removing a member also stopped returning `group_id`.

The last two lines concern the Claude Enterprise Analytics API. There, `actor.email` was dropped from both the per-user usage report and the per-user cost report in favor of `actor.email_address`, and the activity summaries response swapped `summaries` for `data`.

These removals came with a new version. Within any one version, Anthropic preserves existing input and output parameters. It may still add optional inputs, add output values, alter the conditions for specific error types, or add variants to enum-like output values, so the readers pick out the fields they need and tolerate extra ones.